A documentation team has an agent that reviews drafts, and they want it to stop running shell commands. Their workaround is a line in the prompt asking it not to.

Claude Managed Agents handles this in configuration. The prebuilt tools in `agent_toolset_20260401` can be enabled all at once or set individually with `enabled: true/false`. Entries in `configs` override the defaults per tool:

```json
{
  "type": "agent_toolset_20260401",
  "default_config": { "enabled": true },
  "configs": [
    { "name": "bash", "enabled": false },
    { "name": "web_search", "enabled": false },
    { "name": "web_fetch", "enabled": false }
  ]
}
```

This leaves the file tools on and switches off the shell and both web tools. If the reviewer later needs to check links, the team can enable `web_fetch` and narrow it with `allowed_domains` or `blocked_domains`, the settings that restrict the web tools.